**`workspace_uuid` and `transparency_log_leaf_index` in a rebuild**

`workspace_uuid` and `transparency_log_leaf_index` can appear on an Access Transparency event in the Activity Feed, yet neither belongs to the field set of leaf version `0x01` or `0x02`. A verifier of the beta transparency log (Claude Compliance API) ignores them when it rebuilds the leaf, which is the log entry for that event. These served lines contribute nothing to the canonical JSON:

```json
"workspace_uuid": "b6ce2143-1083-d4a7-247c-17530f55a076",
"transparency_log_leaf_index": 17
```

Any other served field outside the version's set is ignored in the same way.